**Pre-release audit: four ways a failed turn's tool calls can still run**

A response from Claude occasionally fails to match the schema you supplied. On models later than Claude 5.5, the stop reason `schema_enforcement_failed` marks this rare case. The Claude SDK tool runner (beta) exits its loop at that stop reason unless your code changes the messages in that turn, and it normally leaves the failed turn's tool calls unexecuted. Audit your project for the four exceptions.

| Check | Applies to | Risk | Action |
|---|---|---|---|
| SDK release date | Versions released before August 26, 2026 | The runner can run the failed turn's calls, including an unfinished one | Move to the latest SDK version |
| `generate_tool_call_response()` or `generateToolResponse()` | Python, TypeScript | The helper runs the calls of the failed turn | Call it only when the stop reason is `tool_use` |
| `pushMessages()` or `setMessagesParams()` | TypeScript, PHP | Adding the failed turn as the last message makes the runner run its calls | Leave that turn out |
| `run_tools_eagerly` or `runToolsEagerly` | Python, TypeScript | A complete call can run before the turn stops | Keep it off for tools with side effects |

In rows two and four, the first name is the Python spelling and the second is the TypeScript one.

Finish by searching for places where your own code executes a tool call directly, without the runner's help. Each one needs a prior check that the stop reason is `tool_use`.

If your requests use a JSON output format, expect one more outcome: the runner can raise a parse error instead of exiting the loop at that stop reason.